A writer of a crypto newsletter wants to look over the market, be told when something worth noting turns up, and let readers explore a test result for themselves. The TextToQuant plugin handles these jobs from Claude. He can scan the crypto market and set alerts. Any backtest run, meaning a test of a strategy on real market data, can be shared as a public interactive report, which suits his readers. A subscriber who asks for the strategy as code can be served too, since TextToQuant exports a strategy to Pine Script. The scanning that the plugin's listing describes is for the crypto market, while its backtests cover crypto, forex and equities.